Daniel manages the budget for a small team's API use. A developer wants to let Claude look up current information online, and Daniel's forecast spreadsheet has only one cost line, for tokens.

That forecast needs a second line. The feature the developer means is the web search tool in the Messages API, which lets Claude search the web while it works on a request. Each search it makes is billed on top of what the team pays for tokens.

Daniel can see how much searching a request involved, because each search adds a `web_search_tool_result` block to the response. On the token side, dynamic filtering helps with search-heavy requests by keeping only the relevant parts of the results. It is on by default with Claude 4.6 and later models using `web_search_20260209` or a later tool version.